A gardening app on Claude Sonnet 5.5 offers five-day forecasts only after the user picks a home city, which often happens several turns into a chat. The developer needs the forecast tool to appear at that point without restarting the prompt cache.

Adding a tool by reference handles this. It is part of mid-conversation tool changes, a Claude API beta enabled by the header `inline-tools-2026-09-15` or `mid-conversation-tool-changes-2026-07-01`. The referenced tool must already be declared in `tools[]`, with `"defer_loading": True` if it starts hidden. In Python:

```python
tools = [
    {"name": "get_forecast", "description": "Get 5-day forecast",
     "input_schema": {"type": "object", "properties": {"city": {"type": "string"}}},
     "defer_loading": True},
]
```

Once the city is chosen, the app appends a system message to `messages[]`:

```python
messages.append({"role": "system", "content": [
    {"type": "tool_addition", "tool": {"type": "tool_reference", "name": "get_forecast"}},
]})
```

The `tool_addition` block surfaces the declared tool by name, and `tools[]` is never edited.